**Worked example: from customer feedback to a slide deck on a Claude 4.6 or later model**

A developer runs a three-stage pipeline on the Claude API. It labels feedback, summarizes it, and turns the summary into a presentation. The original version used prefills, which are partial assistant messages that Claude completes. After an upgrade to a Claude 4.6 model, every request with a prefill on the last assistant turn returns a 400 error, so each stage is revisited.

*Stage one: labeling.* Each comment must be tagged as bug, request or praise. The developer drops the prefill and gives Claude a tool whose enum field holds those three valid labels. Structured outputs, the feature that makes responses follow a given schema, would also suit this classification job.

*Stage two: summarizing.* The old request ended with `Here is the requested summary:\n` so that Claude would begin on the content. The new system prompt says: "Respond directly without preamble. Do not start with phrases like 'Here is...', 'Based on...', etc." A small post-processing step strips the occasional lead-in that survives. XML tags around the output, structured outputs or tool calling were the other candidates.

*Stage three: presenting.* Claude's latest models, Claude 4.6 models among them, follow instructions well when creating presentations, animations and visual documents, and the first result is usually usable. The developer fills in the topic and asks explicitly for design quality:

```text
Create a professional presentation on this quarter's customer feedback. Include
thoughtful design elements, visual hierarchy, and engaging animations where appropriate.
```